**Questions and Answers on Lorikeet and Its Claude Plugin**

*What kind of business is Lorikeet meant for?*
Its Claude marketplace listing describes the users of the platform as complex and regulated businesses. Those businesses use Lorikeet to offer a universal concierge to the people they serve.

*Which sectors does Lorikeet name among its customers?*
By Lorikeet's own account, its customer base takes in crypto marketplaces, HealthTechs and global FinTech companies, plus other complex businesses.

*How does the concierge reach customers?*
The listing says Lorikeet provides it with AI agents, which work across email, chat and voice.

*Does the plugin include tools related to guardrails?*
Yes. Three of the listed tool names mention guardrails. Two are list tools, `list_guardrails` and `list_agent_guardrails`, and the third is `get_guardrail`. A fourth tool, `list_message_checks`, is named for message checks.

*Which tools deal with workflows?*
Four names in the plugin's tool list contain the word "workflow." One is a list tool, `list_workflows`. The other three are `get_workflow`, `get_workflow_context` and `get_natural_language_workflow_guidelines`.

*How do the workflow and guardrail groups differ in their naming?*
Each has four tools when message checks are counted with guardrails, but the balance is reversed. The workflow group has one `list_` tool and three `get_` tools. The guardrail and message-check group has three `list_` tools and a single `get_` tool, `get_guardrail`.